To get from an Unreal game's gameplay or UI to Zoom services, a call crosses two intermediate stages in a Zoom Meeting SDK integration. The Unreal Wrapper receives it first, and the Meeting SDK Core, the SDK's native behavior baseline, receives it next. In order, the four stages are Unreal Gameplay/UI, Unreal Wrapper, Meeting SDK Core and Zoom services. The partner-built Zoom plugin for Claude (anthropics/knowledge-work-plugins on GitHub) calls this sequence the reference flow and gives it in the Unreal Architecture page of its Meeting SDK skill.